**Textbook passage: sentence density and visual structure in Claude Fable 5.1's replies**

A hard-to-read chat reply can have two distinct causes, and prompts for Claude Fable 5.1 on the Claude API treat them separately.

The first is density. Claude Fable 5.1 uses few stock phrases and little unexplained jargon, yet in some cases its sentences are longer, and its paragraph breaks rarer, than those of Claude Fable 5. The fix targets *mannered prose*, writing that swaps direct statement for metaphor and flourish. One sentence tends to be enough:

```text
Please remove all mannered prose.
```

A longer version defines the fault. It shows the mannered writer producing "a dial worth turning" where "a parameter worth varying" would do. It argues that such phrases exist to display the writer, that they add work for the reader, and that they lose precision, since a metaphor imports connotations the writer neither chose nor controls. It ends with "When a literal phrase is available, use it." Either version is best placed in a user message, with the system prompt as the second choice.

The second cause is visual structure, meaning lists, headers, and bold. Anthropic's sample rule sorts chat exchanges into three cases. In a tutoring app, a student who asks for a list gets one, and so does a question with enough facets that bullets make it clearer. A student who explicitly asks for minimal formatting always gets text free of bullet points, headers, lists, and bold emphasis. A student who writes about exam nerves is in a personal or emotional exchange, which stays in plain prose, as do conversational ones.